**Changing a server setting while mock SSO is on**

*Quick one. Self-hosted Claude Managed Agents, Compose stack, started with `docker-compose.oidc.yml`. How do I change a server setting and get it applied?*

Make the edit in `compose.config.oidc.yaml`. When the stack runs with the release's mock sign-in provider, that file takes the server's settings, and `compose.config.yaml` is the wrong place for them. Afterward, restart the server container:

```bash
docker compose restart cma-server
```

Use your `docker compose` terminal for this. In a newly opened terminal, first run `export COMPOSE_FILE=docker-compose.yml:docker-compose.oidc.yml`, because that setting doesn't carry over between terminals. The mock provider gives an administrator's token to anyone who reaches it, so this stack should hold throwaway data only.